For requests to Claude's `/v1/messages` endpoint, two data handling questions about caching prompt prefixes have the same answer: eligible. The first is zero data retention, abbreviated ZDR, where eligibility comes with restrictions that apply to Covered Models. The second is HIPAA readiness, where the status is listed as eligible. The feature holding both statuses is prompt caching, and `/v1/messages` is its applicable endpoint.